**Seeing the last message and remaining work at a stop (Python Agent SDK)**

At a `Stop` hook event, a Python Agent SDK callback may want Claude's last message, the background work still in flight in this session, or the tasks scheduled within the session. The message text is the string `last_assistant_message`. In-flight work is `background_tasks`, a list of `BackgroundTaskSummary`, and session-scoped scheduled tasks are `session_crons`, a list of `SessionCronSummary`. All three are optional keys of `StopHookInput`.

```python
def summarize_stop(hook_input):
    print(hook_input.get("last_assistant_message"))
    print(hook_input.get("background_tasks", []))
    print(hook_input.get("session_crons", []))
```